On first adopting the `owner-liveness-sweep` action from anthropics/claude-plugins-community, the owner baseline at `.github/owner-baseline.json` has to be created from what GitHub currently returns. Owners that resolve in the live results are written into a fresh baseline. Those that fail to resolve show up in the report only and are never added to the file. The mode that performs this initial write is `seed`.